**Clicking at a point, at the cursor, or with a modifier**

A desktop driver for Claude's computer use tool has to handle a click at given `[x, y]` pixels, a click with no position at all (act at the current cursor), and a click with a key like `"shift"` held down. In the TypeScript SDK's beta computer toolset, one method covers these cases: `left_click` on `BetaAbstractComputerToolset20260801`. The position arrives in `input.coordinate`, possibly null or undefined, and the modifier arrives in `input.text`. Return nothing from it; the confirmation Claude reads is `Clicked.` Inside the method, with `this.display` as your desktop wrapper:

```typescript
await this.display.click(input.coordinate, input.text);
```